**We batch tooling updates once a quarter. Can a new `axt-verify` release wait for that window?**

Not if it adds a leaf version. A leaf version is the set of fields that Anthropic's Access Transparency transparency log (beta) writes into each entry. Once an `axt-verify` release that rebuilds a new version is published, assume that your organization's log can begin writing that version at any moment. Install the release as soon as it is out instead of holding it for the quarterly batch.

Teams that maintain their own verifier face the same timing. Before the log switches, that code must already know the new version's fields and the rule for which entries to rebuild for an event.